**Q: I'm new to Zoom's developer tools and a bit lost in the menus. Where do I click to find the keys for the Cobrowse SDK?**

Start in your Zoom Workplace account. The Zoom plugin for Claude, in Anthropic's knowledge-work-plugins repository, gives three steps in its Zoom Cobrowse SDK get-started guide:

1. Open the SDK account web portal by going to **Advanced** > **Zoom CPaaS** > **Manage**.
2. Click **Build App**.
3. Find your SDK credentials in the **Cobrowse** tab.

You receive four credentials: an SDK Key, an SDK Secret, an API Key and an API Secret. The guide says to save them securely, since you need them in the next step, generating JSON Web Tokens. The stated prerequisites are a Zoom Workplace account with SDK Universal Credit and a Video SDK app in Zoom Marketplace.